**Q: If I add an extension to `extensionsInfo` in my Server Card, that switches the feature on in MCP Inspector, right?**

No. An `extensionsInfo` entry never enables a feature in the MCP Inspector, and it never hides one either. Whether your server supports an extension is decided by the capabilities it negotiates on the live connection.

A Server Card is a static JSON document describing a remote MCP server, and it is advisory. The web client (2.21.0 and later) lists the `extensionsInfo` entries from the card's remotes under **Extensions info**, each with a **Trusted** or **Untrusted** badge. Even a trusted entry doesn't change which extensions count as supported, so the server itself has to negotiate the capability.